**Can I just answer "standard materiality thresholds" during the corporate-legal plugin's setup?**

You can say it, but expect a follow-up question. The cold-start-interview skill in the corporate-legal plugin of Anthropic's claude-for-legal repository tells Claude not to write generic placeholders into the practice profile, the config file that records your house positions. It uses "standard materiality thresholds" as its example of a vague answer and instructs Claude to ask what that means in numbers. The reason the skill gives is this: "The practice profile is only useful if thresholds are actual thresholds."